**Q: With 300 contracts in one data room folder, I'd expect serious problems to be raised as they're found, before the whole folder is done. Is that how the diligence-issue-extraction skill is written?**

That is right. For large categories, with 300 contracts as its example, the skill in Anthropic's claude-for-legal corporate-legal plugin tells Claude to process documents in batches. After each batch, Claude is to update the running issues list and flag any red finding immediately. Red is the severity for issues that affect deal value or structure. The instruction is explicit that a deal-affecting issue should not wait until the full category has been reviewed.